Every `bucket_width` value comes with its own bucket limits. The parameter belongs to `/v1/organizations/usage_report/messages`, the usage endpoint of Claude Platform's legacy Usage and Cost API for Claude Console organizations, and it selects the fixed interval (the time bucket) into which usage is aggregated.

| `bucket_width` | Default limit | Maximum limit |
| --- | --- | --- |
| `1m` | 60 buckets | 1,440 buckets |
| `1h` | 24 buckets | 168 buckets |
| `1d` | 7 buckets | 31 buckets |

It goes in the query string:

```text
bucket_width=1h
```